**Q: Our analysts want an MCP server back in Excel, but it has one tool we blocked for Claude Desktop. Can I delete the rule for the add-in alone and keep the block on Desktop?**

No. Claude Desktop and the Claude for Microsoft 365 add-in use the same tool rules from the Enterprise Admin Console. Because the add-in drops any server that has a rule, you'd have to remove the rule to bring the server back. Once it's gone, the tool that was set to "blocked" can run in both Claude Desktop and the add-in. If the tool has to stay blocked, keep the rule, and the server then stays out of the add-in.